**`ShoppingToolExecutor` (commerce-agents)**

`ShoppingToolExecutor` is defined in `executor.py` of the `shopping_agent` package in Anthropic's anthropics/commerce-agents repository. It has one handler per tool over the shared frame. It is extended by subclassing, and the subclass is passed on as `executor_class`. The contracts for the shopping agent's tools are held in a different module of the same package, `tools/registry.py`, where they appear in a fixed order.